**I copied the token generator from the Zoom plugin's Linux guide and didn't pass a role. I assume that makes me an ordinary participant by default?**

No, it makes you the host. In the Session Join Pattern guide of the partner-built Zoom plugin (Anthropic's knowledge-work-plugins repository), the `role_type` field of a Zoom Video SDK JWT takes 0 for participant and 1 for host. Both generator functions default to 1: the Python function `generate_video_sdk_jwt` declares `role_type=1`, and the Node.js function `generateVideoSDKJWT` declares `roleType = 1`.

To get a participant token, pass 0 explicitly. With the guide's Python function, that looks like this:

```python
jwt_token = generate_video_sdk_jwt(SDK_KEY, SDK_SECRET, SESSION_NAME, role_type=0)
```

In Node.js the role is the fourth argument to `generateVideoSDKJWT`.